On a mixed team, Olu is the one developer using Windows. Environment variables that a startup hook prepares for his colleagues never showed up for him, and a permission rule written for `C:\work\app` seemed to miss when the path appeared as `c:\work\app`.

Both symptoms were addressed in Claude Code 2.1.111, released April 16, 2026. On Windows, `CLAUDE_ENV_FILE` and SessionStart hook environment files began to apply; previously they were a no-op there, meaning they had no effect at all.

The release also fixed Windows permission rules. Rules with drive-letter paths became correctly root-anchored, and paths differing only in the case of the drive letter were recognized as the same path. Olu could check his version with `claude --version` and update if it was older than 2.1.111.